An analyst with no data file can describe a company's key financial figures in text and still request a ratio analysis. Structured input works as well: Excel files holding financial statements, JSON holding structured financial statements, or CSV holding financial line items. These four forms are the input formats accepted by analyzing-financial-statements, the custom financial ratio skill for Claude that Anthropic publishes in its claude-cookbooks GitHub repository.